Three tweaks sit in one pull request for a fitness-coaching app on the Claude API, labeled "safe speedups": turn on caching, change a display setting, and restructure the agent loop. The author sees no reason to test them.

No latency lever on the Claude API is free. Caching's gain in seconds can be too small to see. A display setting can delay the first text. A change to an agent loop can move seconds either way. A change that adds no cost in dollars can still change answers until an eval says otherwise.

The reviewer should ask for the three as separate changes, so each can be reverted alone. Each one is a win only when the project's eval shows quality held and a measurement shows the wait fell on this workload. Without an eval, the changes remain proposals and their timings are labeled "quality not checked."